**First-time Claude sign-in on AWS, Google Cloud or Kubernetes**

Client assertions from AWS, Google Cloud or Kubernetes are one way for a connector's authorization server to prove that it speaks for an OAuth app in the Claude Console, and a client secret is another. The app's client authentication has to be set up to accept that server. This need comes with the app type that a product without existing Claude sign-in should create for the beta connector sign-up: a confidential client.